To get Anthropic's skills for call prep, deal work and forecasting onto a machine, a user begins by registering the marketplace that hosts them:

```bash
claude plugin marketplace add anthropics/knowledge-work-plugins
```

With the marketplace added, a second command does the installation itself:

```bash
claude plugin install sales@knowledge-work-plugins
```

What these two steps install is the Sales plugin, which lives in the anthropics/knowledge-work-plugins repository on GitHub.